**Zoom Video SDK, Windows, C++: how does a `Json::Value` get onto the command channel?**

In the Zoom plugin from Anthropic's knowledge-work-plugins repository, the Windows example does it in a function called `SendJsonCommand`. It fills `root["type"]` and `root["data"]`, serializes the object with a `Json::StreamWriterBuilder` and `Json::writeString`, copies the result into a `std::wstring`, and broadcasts it through `SendToAll`. `CommandHandler` is the example's wrapper class around the command channel, which carries custom messages between participants.

```cpp
void SendJsonCommand(CommandHandler* handler, const std::string& type, 
                     const Json::Value& data) {
    Json::Value root;
    root["type"] = type;
    root["data"] = data;
    
    Json::StreamWriterBuilder builder;
    std::string jsonStr = Json::writeString(builder, root);
    std::wstring wideStr(jsonStr.begin(), jsonStr.end());
    
    handler->SendToAll(wideStr);
}
```